**Q: How does business-pulse fix QuickBooks duplicate customer rows?**

It filters them out before doing any arithmetic. QuickBooks' sales-by-customer summary gives a customer with sub-customers or jobs two rows holding the same figure, a parent summary row and a total row. The business-pulse skill in Anthropic's Small Business plugin tells Claude to drop rows whose metadata type marks them as a total before ranking or summing, and to keep the parent summary row. The skill doesn't treat the duplication as a rare edge case. It calls it "a guaranteed error on any book that uses jobs or sub-customers," and it says that in the trades this describes most books.